**Q: Thin research results in privilege-log-review. What are my options?**

Four. In Anthropic's claude-for-legal repository, the litigation-legal plugin's privilege-log-review skill tells Claude to report how many results the legal research tool returned, say that coverage appears thin for the rule or doctrine, and then ask the attorney to choose:

1. Broaden the search query.
2. Try a different research tool.
3. Search the web. Those results are tagged `[web search — verify]` and should be checked against a primary source before anyone relies on them.
4. Leave the `[UNCERTAIN]` marker in place and stop there.

Claude's scripted message closes with "Which would you like?", so the choice stays with the attorney.